A general counsel at a retail chain wonders how a tool could rate a new lawsuit by her department's own standards, or know which law firms she uses, without being told each time.

The `/matter-intake` skill in the litigation-legal plugin (Anthropic's claude-for-legal repository) begins by loading the practice profile, a file kept at this path:

```
~/.claude/plugins/config/claude-for-legal/litigation-legal/CLAUDE.md
```

From it the skill takes three kinds of context. Risk calibration supplies the triage thresholds, materiality and the settlement ladder. The landscape supplies the conflicts method and the outside counsel bench. The stakeholders tell it who to loop in.

The skill also reads `matters/_log.yaml`, the structured log of existing matters in the same configuration folder. It does so to confirm that the new matter's slug, the short identifier generated from the matter name, is unique.